Shutting the server API key out of all routes on a self-hosted Claude Managed Agents server has one prerequisite and one cost. The prerequisite is at least one accepted OpenID Connect issuer, listed under `auth.issuers`, which is unset by default. The cost is that every admin CLI command taking that key stops working. The switch is `auth.refuse_server_api_key`, changed from its default `false` to `true`. Each of these two single sign-on settings can be set only in the server's YAML settings file.

```yaml
auth:
  refuse_server_api_key: true   # needs at least one entry in auth.issuers
```